**Every fallback model needs async tool support**

One fallback model without async tool support is enough to make a Claude Messages API request fail with a 400 error. The check covers requests that include the wait tool for async calls, a running result for a call in progress, or a late result for an earlier call. Switching models in your own client code doesn't lift the requirement, since that model needs the support too. For server-side fallback, verify every model named in `fallbacks`.